Competing drugs trialed or approved only outside the US can escape a ClinicalTrials.gov search. Approvals can be checked at EMA, PMDA (Japan), NMPA (China) or in the sponsor's announcement. Trials can be found through WHO's ICTRP portal, pooling national and regional registries, and then CTIS (EU), ChiCTR and the CDE drug trial platform at chinadrugtrials.org.cn (China), or jRCT (Japan). Anthropic's asset-comps skill, in anthropics/life-sciences, gives this guidance and instructs Claude never to build URLs for these sites, only to use addresses a search returns. Sites that can't be reached or read don't count as searched and are noted in `anomaly_flags` for the report's Gaps.